**Q: I flipped `setup.skip` to `false` in Argo CD so our Claude Enterprise MCP tunnel would run setup again. What's left, and do I leave it that way?**

The next step is to start a full sync. If the previous sync failed, start this one the way the documented fix "An Argo CD sync fails at setup" describes.

An install that uses your own certificate authority (CA) has one more step, which is to set the value back afterward. The sequence is:

1. Set `setup.skip: false`.
2. Start a full sync.
3. With your own CA, return `setup.skip` to `true`.

Keep the `mcp-tunnel` Secret throughout, because it can hold a CA already on the tunnel, which setup keeps. If setup needs a token and has no valid one, run setup with a new token instead.